Checking your own account details, seeing your usage limits, and reviewing where you are signed in are all self-service tasks in Claude for Government. They are open to every account holder and have no effect on other users. The place for them is the Account portal, an area of the Claude for Government web portal. Someone who needs to manage other people will not find those controls there, because the Account portal covers only the signed-in person.